# A three-turn cache check, turn by turn

For a deployed commerce agent, the commerce-prompt-caching skill in Anthropic's commerce-builder plugin recommends running one conversation of three turns and reading the usage of the second and third. It is the only check that exposes a proxy or retry layer that rewrites requests. The sequence below applies to the `anthropics/commerce-agents` reference agents.

**Turn one.** The session's first call carries no rolling marker, the cache breakpoint that otherwise sits on the newest persisted message. Each model call logs one line through `log_model_call`, with usage counters and its own time, on `shopping_agent_runtime.orchestrator` or `merchant_agent_runtime.orchestrator`. When the turn ends, `turn_complete` reports `elapsed_ms` and `usage`, the turn's calls summed by `usage_totals` in `commerce_common/turn.py`.

**Between turns.** The stored conversation has to stay as it was. A marker written into it would leave the history with one more marker every turn, and an earlier message that is edited or removed rewrites the messages span and invalidates signed thinking blocks. The skill lists both as breaking a hit.

**Turn two.** This is the first reading that matters. Zero cache reads at this point means that the prefix changed.

**Turn three.** The usage is read a second time.

**Any turn that reaches its capped last round.** That round uses `tool_choice: none`, and the loops skip the rolling marker on it. The miss is limited to the messages span, while the system and tool spans still hit.